Running a callback ahead of each Bash call in a TypeScript Claude Agent SDK application means adding an entry under `PreToolUse` in the `hooks` option of `query()`, with `matcher: "Bash"`. The callback's signature is `async (input: HookInput): Promise<HookJSONOutput>`. An early check on `input.hook_event_name` lets the compiler resolve the correct `tool_input` shape for that event, because `HookInput` is a union discriminated by that field.

```typescript
import { query, type HookInput, type HookJSONOutput } from "@anthropic-ai/claude-agent-sdk";

const auditBash = async (input: HookInput): Promise<HookJSONOutput> => {
  if (input.hook_event_name !== "PreToolUse") return {};
  return {}; // no decision, normal permissions apply
};

for await (const message of query({
  prompt: "Refactor the auth module",
  options: {
    hooks: {
      PreToolUse: [{ matcher: "Bash", hooks: [auditBash] }]
    }
  }
})) {
  if (message.type === "result" && message.subtype === "success") {
    console.log(message.result);
  }
}
```